"Building Products on Claude Opus 4.7" is an on-demand Anthropic webinar aimed at two groups: people evaluating Claude for their product, and people already building on it. According to Anthropic, the session delivers concrete, practitioner-level insights from two teams that run Claude in production, Solve Intelligence and Blitzy, along with practical takeaways that viewers can apply immediately.